To see every matter at once and find out which one is active, a lawyer using the regulatory-legal plugin from anthropics/claude-for-legal can get a table with six columns: Slug, Client, Matter type, Status, Opened and Active. Claude builds it by going through the files matching `matters/*/matter.md` and taking status from the front-matter or opening lines of each. An asterisk (`*`) flags the active matter. Closed matters stored in `_archived/*`, if there are any, are listed apart under an "Archived" heading. The matter-workspace skill produces this view through one subcommand:

```
/regulatory-legal:matter-workspace list
```